The S&P Global plugin's `earnings-preview-single` skill, which produces one-company earnings previews, bars Claude from general web access. It names `WebSearch`, `WebFetch`, `web_search`, `brave_search` and `google_search`, and also rules out any browser, URL fetch or web scraping tool. The ban holds even when Kensho Grounding, the skill's permitted search source, is slow, returns nothing or is temporarily unavailable. On an empty result, the instruction is to rephrase the query or note "data not available" in the report.